Mei works on Vertex and relies on the small pull request indicator at the bottom of her Claude Code terminal. While setting up a fresh container, she needs to know which GitHub credentials that indicator depends on.

The indicator is the footer PR badge. Claude Code 2.1.251 (August 28, 2026) changed how it gets its data on Bedrock, Vertex, and Foundry, and when telemetry is off. In those setups it began calling the GitHub API directly instead of running `gh pr view`. The token comes via `gh auth token`, `GH_TOKEN`, or `GITHUB_TOKEN`.

So Mei makes one of those three available in the container. She can have the GitHub CLI signed in so that `gh auth token` returns a token, or she can set `GH_TOKEN` or `GITHUB_TOKEN` in the environment before starting Claude Code.